**Taking a provisioned skill out of every user's list**

To make a provisioned skill disappear from users' Customize > Skills lists in a Claude Team or Enterprise organization, an owner first finds it among the organization's provisioned skills. All of them are listed on the "Inventory" tab of Organization settings > Plugins & skills, which can be searched by name or narrowed with **Source** at "Your organization" and **Type** at "Skills." The owner then clicks the menu button ending that row and chooses "Remove from library."